Finding out which versions a skill has in the Claude API takes a GET request to that skill's versions path. Only one path parameter must be filled in: `skill_id`, the identifier of the skill being looked up.

```
GET /v1/skills/{skill_id}/versions
```

Because the path stops at `versions` and names no particular version, the request covers the skill's versions as a list. The Claude API calls this endpoint List Skill Versions.